**Q: What do I actually change to fold the compile step into the translation step in the Claude Code Migration Kit, and what can go wrong?**

The kit calls this dissolving Step 4 into Step 3, and it applies when the target's typecheck is cheap. It is an edit to the installed `.claude/settings.json`, made at the gate: you remove the typecheck denies so that the loop may run the typechecker. The hazard is that the file, copied from `templates/settings.json`, may never have been installed. In that case there is nothing to edit, and the dissolve silently proceeds with no guardrails at all. One early run did exactly that, end to end. The kit's instruction is "Install first, then dissolve."